**Contextual Retrieval cookbook: one embedding call per chunk, or batched? Which model?**

Batched, with Voyage AI's `voyage-2` model. The `VectorDB` Python class in the Claude Cookbook's Contextual Retrieval guide (September 2024) sends text chunks 128 at a time and shows progress with a tqdm bar. Here `self.client` is a `voyageai.Client`:

```python
batch_size = 128
with tqdm(total=len(texts), desc="Embedding chunks") as pbar:
    result = []
    for i in range(0, len(texts), batch_size):
        batch = texts[i : i + batch_size]
        batch_result = self.client.embed(batch, model="voyage-2").embeddings
        result.extend(batch_result)
        pbar.update(len(batch))
```

Each call returns the batch's vectors through the `.embeddings` attribute, and the loop appends them to one list. The progress bar advances by the actual length of each batch, so a final batch smaller than 128 is counted correctly. This loop lives in the class's `_embed_and_store` method.